While students work, a middle school civics teacher moves between desks with the plan in one hand. He needs a quick reminder of each group's supports and one useful thing to say to each group.

Two rows of the Tier Design table in the social studies teacher plan from Anthropic's `k12-lesson-differentiation` skill cover this. Scaffolds / extension cells are fragments of at most 25 words. They name the scaffolds in play for Below, the supports for At, and the extension for Above along with which R7 quality type it meets. R7 is the skill's rule on progressive scaffolding, and it accepts four extension types: new cognitive operation, historiographic or disciplinary insight, forward-standard preview, and open generative task.

The Conferring move row gives one specific prompt per tier, so the teacher has three prompts in total, one each for Groups A, B and C.